**Q: How does Claude get to open and change documents in the Claude Academy "Claude with Amazon Bedrock" chatbot project? Which tools are involved?**

Two core tools do it, and both are implemented by the project's Model Context Protocol (MCP) server. One tool reads the contents of a document, and the other updates the contents of a document. Together they give Claude its document reading and editing capabilities in the CLI chatbot. The MCP client has a separate role, which is handling user interaction and the chat interface. The documents that the two tools operate on are fake ones, kept in memory instead of on disk.